To show on an internal dashboard when each MCP tunnel certificate was retired, an operations analyst had been writing down the time by hand. The response to the retirement call already carries it. The Claude Admin API's beta Archive Tunnel Certificate endpoint returns a `BetaOrganizationTunnelCertificate` object, and an example 200 response looks like this:

```json
{
  "id": "tcrt_01JmWq4ZxnBvR7tKpY2sLdH9",
  "archived_at": "2024-11-01T23:59:27.427722Z",
  "created_at": "2024-10-30T23:58:27.427722Z",
  "expires_at": "2024-10-30T23:58:27.427722Z",
  "fingerprint": "9f86d081884c7d659a2feaa0c55ad015a3bf4f1b2b0b822cd15d6c15b0f00a08",
  "tunnel_id": "tnl_01Hx9Kp2RtQvMn3sWbYdLcF8",
  "type": "tunnel_certificate"
}
```

She can read `archived_at` for the timestamp and match rows with `id` and `tunnel_id`. The object also holds `created_at`, `expires_at`, `fingerprint` and a `type` of `"tunnel_certificate"`. The endpoint is deprecated, superseded by `/v1/tunnels` on the Claude API, and will be removed after a migration window.